**Zoom Role Scopes in the Zoom Plugin's OAuth Reference**

Anthropic's knowledge-work-plugins repository on GitHub contains a partner-built Zoom plugin for Claude at `partner-built/zoom-plugin`. Its OAuth skill carries a reference file, `skills/oauth/references/granular-scopes.md`, that pairs Zoom API endpoints with their granular OAuth scopes, the permission strings tied to individual endpoints. The file names developers.zoom.us/docs/integrations/oauth-scopes-granular/ as its origin.

Under Zoom Account, the Roles group has eight endpoints, and the reference gives each of them three scope variants: a plain scope with no suffix, the same scope ending in `:admin`, and the same scope ending in `:master`. List roles shows the pattern:

```
role:read:list_roles
role:read:list_roles:admin
role:read:list_roles:master
```

The eight endpoints fall into two groups. Five of them act on roles as objects. Creating a role takes `role:write:role`, reading a role's information takes `role:read:role`, changing that information takes `role:update:role`, and deleting a role takes `role:delete:role`. Listing all roles takes `role:read:list_roles`.

Three more endpoints deal with who holds a role. Assign a role is listed with `role:write:member`, Unassign a role with `role:delete:member`, and List members in a role with `role:read:list_members`.

The third segment of the scope separates the two groups: `role` and `list_roles` refer to the roles themselves, while `member` and `list_members` refer to membership. All eight base scopes also appear with the `:admin` and `:master` endings, so deleting a role can be written as `role:delete:role`, `role:delete:role:admin` or `role:delete:role:master`.